**Q: How do I smoke-test the claude-quickstarts Vercel sandbox demo, and where do I look if the runner dies right at startup?**

Create a session against the demo agent and environment from the `vercel/` directory, then read the function's logs:

```sh
lock=../webhook-demo/claude-lock.json
agent=$(jq -r '.resources["./agents/webhook-demo.md"].id' "$lock")
environment=$(jq -r '.resources["./environments/webhook-demo.yaml"].id' "$lock")
ant beta:sessions create --agent "$agent" --environment-id "$environment" \
  --initial-event '{type: user.message, content: [{type: text, text: "Which tools do you have? Try each one."}]}'
vercel logs <project>.vercel.app
```

The Sandbox's own output, the `[runner]` lines that begin with `credential=per-session token`, appears in the Vercel project under Observability -> Sandboxes. For a startup crash, `vercel logs` is enough, because the Vercel Function copies the runner's first 30 seconds of output into its own log.